**Q: After I create a Managed Agents agent with the standard toolset, where in the response can I see what the defaults ended up as?**

Read `default_config` on the toolset entry. The Create Agent endpoint (`POST /v1/agents`, in beta, with `anthropic-beta: managed-agents-2026-04-01`) returns an agent whose `tools` array holds the `agent_toolset_20260401` entry, and that entry includes `default_config`, the resolved default configuration for agent tools.

Two fields live there: a boolean `enabled` and a `permission_policy`. The policy is a `BetaManagedAgentsAlwaysAllowPolicy`, a `BetaManagedAgentsAlwaysAskPolicy` or a `BetaManagedAgentsAutoPolicy`. Next to `default_config` is the `configs` array, which holds configuration objects for individual tools such as `bash` or `grep`, each with an `enabled` flag and a `permission_policy` of its own.